While moving a booking app onto a cluster, Aisha finds that one settings file mixes feature toggles with a database password. She needs to decide where each value should live.

Guidance for this appears in the example Kubernetes Operations skill, part of the enterprise-devops sample plugin in the plugin-dev advanced plugin example (anthropics/claude-plugins-official). It separates values by sensitivity. ConfigMaps store non-sensitive configuration: environment-specific settings, application configuration files and feature flags. Secrets store sensitive data: API keys and tokens, database credentials and TLS certificates. Aisha's toggles therefore belong in a ConfigMap, and the password is Secret material.

For production, the skill advises external secret management and names Vault and AWS Secrets Manager. It adds three further rules: never commit secrets to git, rotate secrets regularly, and limit secret access with RBAC.